**No beta header needed for Skills on the Claude API**

A developer attaching a Skill (a packaged procedure for Claude) to a request calls the ordinary `client.messages.create` method of the Anthropic Python SDK and adds no beta header. This works because Skills have reached general availability on the Claude API. Integrations that keep sending the old header are unaffected and behave as before. The header in question, now optional, is `skills-2025-10-02`.